Editing a stored summary file is the alternative a developer may prefer over regenerating the whole summary when a long Claude conversation gains new turns. The Claude Cookbook's Python demo of instant compaction takes the other route: it holds the summary in memory, where production code would write to a `session_memory.md` file, and has Claude produce the complete text again at each update. That regeneration exists for demo purposes and happens in the `_update_session_memory` method of `InstantCompactingChatSession`.